Zapier for Customer Support, listed among the plugins in the Claude marketplace, works through Zapier and has two ways of running. It can be run once from a chat, or it can be set up as an automation that runs for every new ticket. The plugin handles support queues in Zendesk, Freshdesk, Help Scout, Intercom and Front.